**Extra required values when creating an Enterprise project in Claude**

An Enterprise user who creates a Claude project may need to fill in more than a name, description and visibility. Where the organization tracks spend by cost code and requires tagging, every required tag needs a value. These are project tags, currently in beta. Choose the wording carefully: everyone in the organization can see tag names and values, which makes them the wrong place for sensitive information.